Launching a scripted run of many subagents from Python depends on two version numbers. The Claude Code CLI must be v2.1.154 or newer, because that is the minimum for dynamic workflows (JavaScript orchestration scripts written by Claude and executed by a runtime). A Python developer meets this minimum through the package version: releases of `claude-agent-sdk` from 0.2.90 onward bundle a CLI that qualifies. Pinning the Claude Agent SDK dependency as `claude-agent-sdk>=0.2.90` therefore covers the CLI requirement too.